Ritu runs a small bakery and wants to learn how AI could help with ordering and customer emails, but she doesn't want to pay for a course or hand over her details just to see what's on offer. Claude Academy suits her: it is Anthropic's home for learning, offering structured courses and tutorials on AI and on Claude, and it costs nothing. She can open the catalog and look through the courses without signing in at all. If she later decides to work through a course and wants her place remembered, she can sign in with a free Claude account, which is what saves progress and makes completion badges available. For browsing alone, no account is involved.